**How one request became two bookings**

An office manager, Gareth, asked Claude once for a meeting room and later found the room listed twice under his name. He reports it to the team behind the company's MCP server, the program that gives Claude its booking tools.

The cause lies in how a tool that changes data can fail. The booking API saved the booking and then timed out before replying. With no reply, the tool treated the call as failed even though the room was booked, and when Claude tried again, a duplicate appeared. This makes booking riskier than a read-only search.

In the MCP Python SDK, any data-changing tool needs three guards: an error message telling Claude not to retry when the outcome is unknown, a real error raised with `ToolError`, and annotations such as `read_only_hint=False` that say the tool changes data.